**Q: I thought tracing an LLM meant logging whole conversations. Why do my Claude spans show agent names and latency but no text from the chat?**

Conversation text is opt-in. OpenTelemetry tracing for the Claude API has a setting called the content mode, which decides whether spans carry model prompts and responses. Its default is Metadata only, written `metadata_only` in the Anthropic SDK, and that mode leaves both out.

What you do get in Metadata only:

- identifiers
- timing and status
- token counts
- text that you chose yourself, such as the names and descriptions of your agents and tools, and the names of your MCP servers

That last item explains the agent names you see. Prompts and responses appear only in the other mode, Full content (`content` in the SDK).